Response speed is a funnel conversion measure in the growth-pulse skill of Anthropic's small-business plugin, based on the median first response time. The default thresholds are green under 1 hour, yellow at 1 to 24 hours, and red over 24 hours. According to the skill's thresholds file, the measure "deserves attention out of proportion to its size", since inbound leads go cold fast and it is the cheapest thing on the list to fix.